**Device Bound Session Credentials (DBSC) and Trusted Devices**

Device Bound Session Credentials (DBSC) is a mechanism that some browsers, such as Chrome, use to tie a sign-in to a key stored on the computer. It matters for Trusted Devices, the off-by-default setting that requires a verified device before anyone views or steers a Claude Code Remote Control session. If claude.ai accepts the DBSC key for Trusted Devices, the member might not be prompted to sign in or to enroll the browser. That holds only while the browser keeps proving that it has the key.